A property-management assistant fetches the photo that a tenant attached to a repair request. Today the tool pastes the base64 data into a text string and hopes Claude can make sense of it.

On the Claude API, a custom tool's `tool_result` can carry the picture as a real `image` block. Make `content` a list and place the image next to any `text` blocks:

```json
{
  "type": "tool_result",
  "tool_use_id": "toolu_01A09q90qw90lq917835lq9",
  "content": [
    { "type": "text", "text": "Unit 4B, kitchen ceiling" },
    {
      "type": "image",
      "source": {
        "type": "base64",
        "media_type": "image/jpeg",
        "data": "/9j/4AAQSkZJRg..."
      }
    }
  ]
}
```

Written material works the same way with a `document` block. A tool that retrieves the building's maintenance notes could include `{"type": "document", "source": {"type": "text", "media_type": "text/plain", "data": "Roof patched in spring"}}` in its list. Computer use and browser use member results can't contain documents.